**How would I print the claims my Python token provider sends during Claude API federation? It talks straight to the Idira SWA Agent.**

Set `SPIFFE_ENDPOINT_SOCKET` to the agent's socket, then fetch a JWT-SVID (the short-lived token from Idira Secure Workload Access, or SWA) with py-spiffe and decode its second segment:

```python
import base64, json
from spiffe import JwtSource

with JwtSource() as source:
    svid = source.fetch_svid(audience={"https://api.anthropic.com"})
payload = svid.token.split(".")[1]
claims = json.loads(base64.urlsafe_b64decode(payload + "=" * (-len(payload) % 4)))
print("iss:", claims["iss"])
print("sub:", claims["sub"])
print("aud:", claims["aud"])
print("lifetime (seconds):", claims["exp"] - claims["iat"])
```

The `"="` characters pad the segment before base64url decoding. Those four values are the ones to check when a Workload Identity Federation exchange fails.

Run the script where the workload runs. From a debug container or host shell that your node group's policy doesn't match, SWA issues no JWT-SVID.